Kenji writes a desktop Model Context Protocol (MCP) client, not a server. Every icon discussion he has come across was about servers branding themselves, so he assumes his application has no way to present its own logo or home page through the protocol.

The `icons` and `websiteUrl` metadata from MCP proposal SEP-973 (created 2025-07-15, status Final) is not limited to servers. Both fields sit on the `Implementation` object, which describes an MCP implementation, and the proposal says servers and clients can both use them for all implementations. Its expectation was only that initial use would be for server-provided implementations. Kenji can fill in `icons` with his application's logo and `websiteUrl` with its site in his client's own `Implementation`. Both fields are optional, and he should confirm details in the current MCP specification, since SEP-973 does not reflect later protocol changes.